The README of Anthropic's `browser-use-demo` quickstart compares its Playwright-based browser tool for Claude with coordinate-based automation. Besides the reliability of `ref` element targeting, it claims two more advantages. Direct DOM manipulation provides structured visibility into page elements and their properties, which enables precise interactions with dynamic content, hidden elements and complex web applications. Web-specific actions are the second: the tool has built-in support for navigation, text extraction and form completion.